Once an Amazon seller's month is complete, it can be closed and reconciled in Claude. The work draws on the month's activity, the settlements that overlap that month, balances carried across the month's boundaries and the status of payouts. In the Amazon Selling Partner plugin, a beta listing on the Claude marketplace, the skill described as retrieving these records and closing the month is `finance-month-end-closer`.